# Following a JWT-SVID from the SPIRE Agent to an application container

In a Kubernetes pod that uses Workload Identity Federation to call the Claude API, the identity token passes through four points before the application can present it to Anthropic. The token is a JWT-SVID, SPIRE's signed JWT naming the workload's SPIFFE ID.

**1. The agent socket.** SPIRE Agent exposes a socket on the host. Mount it into the spiffe-helper sidecar container, whose `agent_address` setting names the path.

**2. The sidecar.** spiffe-helper asks the agent for a JWT-SVID with a given audience and writes the result to a file. Before that token expires, it fetches a replacement. It operates in daemon mode unless configured otherwise, and this `helper.conf` spells the mode out:

```text
agent_address = "/run/spire/sockets/agent.sock"
cert_dir      = "/var/run/secrets/anthropic.com"
daemon_mode   = true

jwt_svids = [{
    jwt_audience       = "https://api.anthropic.com"
    jwt_svid_file_name = "token"
}]
```

**3. The shared volume.** The output path combines `cert_dir` and `jwt_svid_file_name` into `/var/run/secrets/anthropic.com/token`. Back that directory with an `emptyDir` volume set to `medium: Memory`, and mount it at `/var/run/secrets/anthropic.com` in the sidecar and in the application container alike. The token is a bearer credential, and a memory-backed volume means it never lands on the node's disk.

**4. The environment variable.** The application container learns the file's location from this setting:

```text
ANTHROPIC_IDENTITY_TOKEN_FILE=/var/run/secrets/anthropic.com/token
```

Three values describe one place: the helper's `cert_dir`, the volume's mount path in both containers, and the directory portion of `ANTHROPIC_IDENTITY_TOKEN_FILE`. The last path segment of the variable, `token`, corresponds to `jwt_svid_file_name`.